**`events/poll` when an event type is removed or changed**

`events/poll`, the request/response delivery mode of the Model Context Protocol (MCP) Events extension (SEP-3415, Final, created 2026-10-05), has no server-side subscription that a server could terminate. Polling a removed event name simply returns `NotFound`. For a schema changed in place, a server MAY force rediscovery by minting cursors (opaque position markers) that encode a schema epoch and answering a stale one with `Unsupported`, whose `data` carries `"reason": "schema_changed"`. Without that technique, poll clients learn of the change on their next `events/list`.